Up to five business days is the wait to allow for when a new self-serve Claude Enterprise plan is paid from a bank account. Activation depends on Anthropic receiving the funds, so the plan stays inactive while the transfer is still on its way. An organization with a fixed rollout date for Claude should account for that gap when signing up online. The payment method that carries this activation timing is ACH bank transfer.